**Settings precedence in the TypeScript Agent SDK**

Settings precedence is the order that decides which file wins when the TypeScript Agent SDK (`@anthropic-ai/claude-agent-sdk`) loads more than one settings file. Most settings follow this ranking, from highest to lowest:

1. Local settings: `.claude/settings.local.json`
2. Project settings: `.claude/settings.json`
3. User settings: `~/.claude/settings.json`

A local value therefore outranks a project value, and a project value outranks a user value. The order covers most settings, not every one of them.